Attaching a PDF to a quote or deal registration in the Zoom Commerce API uses `POST /commerce/file`, operation ID `uploadFile`. Details of every file associated with a quote or deal registration come from `GET /commerce/files/{associatedReferenceId}/details` (`allFileDetails`), and one such file is downloaded with `GET /commerce/files/{documentReferenceId}`. The Zoom plugin's Commerce reference in anthropics/knowledge-work-plugins places these three file operations under the tag named Platform.